**Adding and viewing federation issuers**

Setting up a new federation issuer in Anthropic's beta Organization API is a `POST` to `/v1/organizations/federation_issuers`, known as Create Federation Issuer. A `GET` on that same path, List Federation Issuers, shows the existing ones, while `GET /v1/organizations/federation_issuers/{federation_issuer_id}`, Get Federation Issuer, returns a single issuer. All three calls must carry an `org:admin` OAuth access token, since Admin API keys are not accepted.